**What does the Hostinger Connector plugin do?**

Hostinger Connector is a plugin listed in the Claude marketplace that lets you deploy, manage and monitor your Hostinger services directly from Claude Code. Its purpose is to keep hosting work inside your coding environment. From the same Claude Code session where you write code, you can ship sites and apps, manage domains and DNS, run WordPress and operate VPS servers. To do this, the plugin connects Claude to Hostinger's remote MCP server. You describe the job in plain language, for example "deploy my static site to Hostinger", and Claude picks the right tool or deployment skill.